Once companies have been enriched, the Apollo plugin for Claude Code and Cowork looks for the decision makers inside them. The people search is confined to those companies by putting their domains in `q_organization_domains_list`, and it is narrowed by the `person_titles` and `person_seniorities` of the ideal customer profile (ICP), with `per_page` equal to 25. This fourth step of `/apollo:prospect` calls `mcp__claude_ai_Apollo_MCP__apollo_mixed_people_api_search`.